**Q: Am I right that the Revolut X plugin comes with some kind of searchable help articles Claude can pull from?**

Yes, it includes knowledge base tools. The Revolut X plugin for Claude, made by Revolut LTD. and listed in the Claude marketplace, has two tools whose names use "kb," short for knowledge base: `list_kb_articles` and `search_kb`. As the names indicate, one lists knowledge base articles and the other searches the knowledge base. They appear in the same tool list as the plugin's balance, order, market data and backtesting tools, such as `get_balances`, `get_order_book` and `grid_backtest`. The plugin as a whole is used through natural language in Claude.